"No number inconsistencies found" counts as a result worth reporting after a pitch deck review, so a clean outcome on critical issues is stated outright and not left unsaid. Where critical issues do exist, meaning those serious enough to block client delivery, they open the report. Both rules on reporting are set for Claude by ib-check-deck, the presentation quality checker in the Pitch Agent plugin of Anthropic's anthropics/financial-services repository.